**Q: Smallest working Python request that turns on file editing for Claude?**

Add one entry with two keys to `tools`. The text editor tool is defined by Anthropic, so the definition needs just a `type` and a `name`:

```python
client = anthropic.Anthropic()

response = client.messages.create(
    model="claude-opus-5-6",
    max_tokens=1024,
    tools=[{"type": "text_editor_20250728", "name": "str_replace_based_edit_tool"}],
    messages=[
        {
            "role": "user",
            "content": "There's a syntax error in my primes.py file. Can you help me fix it?",
        }
    ],
)
```

`text_editor_20250728` is the tool version, and `str_replace_based_edit_tool` is the name that shows up in Claude's `tool_use` blocks. An optional `max_characters` key controls truncation when viewing large files; it is compatible only with `text_editor_20250728` and later versions. Your application still has to run each command Claude requests.